A single trailing asterisk separates "starts with" from "equals" when a Workload Identity Federation rule on Claude Platform tests a JWT's `sub` claim. Written as `team-a*`, the value accepts `team-a` followed by other characters, such as `team-a-build`. Written as `team-a`, it accepts only that exact subject. Letter case counts in either form. The matcher that takes this value in the rule's `match` block is `subject_prefix`.